**The limit of 4 `cache_control` breakpoints with `thread`**

A Claude Messages API request that includes the `thread` parameter (message threads, beta header `message-threads-2026-08-12`) can carry at most 4 `cache_control` breakpoints, the markers used for prompt caching. The count works as follows:

- The top-level `cache_control` uses one.
- Breakpoints on the `system` and `tools` of the create request count again on each continue request.
- Breakpoints on earlier stored messages are not counted.

Exceeding the limit by one returns a 400 error with the code `thread_unsupported_request`.